What Anthropic's content delivery network (CDN) can see of a tunneled tool call in Claude Enterprise depends on the hop. Between a member's app and Anthropic, tool arguments and results are readable to it. Between Anthropic and your proxy, where it only forwards or logs, the requests and their credentials are not, and systems along that hop can't change the Model Context Protocol (MCP) payloads. The protection on this second hop comes from the MCP tunnel's TLS session.